**Q: I'm building retrieval for Claude with Voyage AI embeddings. A colleague insists that a dot product is wrong and that I have to implement proper cosine similarity. Who's right?**

For Voyage embeddings, the two calculations give the same result, so your dot product is fine. According to the evaluation set of the Claude Cookbook guide on retrieval augmented generation (July 2, 2024), Voyage embeddings are normalized to length 1. With vectors of that length, the dot product of two embeddings is equivalent to their cosine similarity.

The equivalence rests on that normalization, which is stated for Voyage embeddings specifically. To compare two Voyage embeddings, take their dot product and use it as the similarity score.